**Q: Do I have to clean up the iOS simulators Claude Code Desktop starts, or does it stop them itself?**

A: The app shuts down simulators it booted when you quit the app, when you archive every session that attached the simulator, and 10 minutes after you detach a device from its pane. There's an exception: if Device Hub (where you manage simulators on Xcode 27) or Apple's Simulator app is running at that moment, the devices are left running.

These rules belong to the iOS Simulator pane, in public beta on macOS. It's available on Pro, Max, Ultra, Team, and Enterprise plans, except in Enterprise organizations with a HIPAA configuration enabled, and not with a third-party provider.